**Server-managed settings in Claude Code**

Server-managed settings are organization policy for Claude Code, delivered from the admin console. They differ in origin from SessionStart hooks, which are setup committed to a repository. They are also distinct from a cloud environment's own configuration, which covers a cloud session's network access, environment variables, network secrets, and setup script.